Checks halting partway through a heavy day is expected behavior on a self-hosted Claude Managed Agents server if risk detection spend has hit $2,000 USD. The amount is measured at list prices and counted per day. What the checks spend comes from their Claude Haiku 5.5 review calls, billed by the server's inference provider, and the ceiling that ends them is the daily spend limit.